Consider an Amazon Bedrock application that counts tokens before each call, and whose endpoint, `bedrock-mantle`, turns out not to show Claude Opus 5.6 in its supported models. The fix is a different endpoint, but only after the developer has checked that token counting and every other feature in use are supported. With that check done, the application calls `bedrock-runtime` and names the model `global.anthropic.claude-opus-5-6`. AWS may route those requests worldwide because of the `global` prefix.